**My values.yaml has the tunnel ID in `api.wif.tunnelId`. That's still the right key when I move the MCP tunnel chart from 1.x to 2.x, isn't it?**

No. Version 2.0.0 of the Anthropic Helm chart for Claude Platform MCP tunnels (research preview) relocated the tunnel ID to `tunnel.id`. Ahead of the upgrade, put your `tnl_...` value at the new key and delete `api.wif.tunnelId`:

```yaml
tunnel:
  id: tnl_...
```

Forgetting to set `tunnel.id` is safe. When the chart's setup component runs again, it picks up the ID that is already saved in the `mcp-tunnel` Secret. The reason to move the value explicitly is that `values.yaml` then stays an accurate description of your deployment.